**Two rules, one download: which applies if `get_message` and `download_gmail_attachment` have different policies?**

The stricter one. In Claude Desktop on third-party inference, `toolPolicy` holds the admin's per-tool rules for a managed MCP server. For Google's Gmail server, the rule on `get_message` always extends to attachment downloads. When `download_gmail_attachment`, the tool that Claude Desktop 19.56994.0 or later adds for opening and saving attachments, has a rule of its own, the download follows whichever of the two is more restrictive. For example, if `get_message` is `"blocked"`, a looser rule on `download_gmail_attachment` won't let Claude fetch the attachment. With no rule on the download tool by name, the `get_message` rule still covers it.